`./scripts/bootstrap` and `./scripts/lint` are the two setup commands for the anthropics/anthropic-cli repository, the GitHub home of `ant`, the official Claude Platform CLI. A contributor runs them in this order:

```sh
$ ./scripts/bootstrap
$ ./scripts/lint
```

According to the repository's `CONTRIBUTING.md`, running this pair installs all the required dependencies and builds the CLI.